**What happens when CLAUDE.md is missing**

CLAUDE.md is the Markdown file that gives Claude Code persistent memory about a project, and its absence means every session starts fresh. Claude Code then has to explore the codebase again, work out which dependencies are needed and understand which features are already implemented. It sometimes makes assumptions along the way, and those assumptions make Claude harder to steer in the right direction.